Claude Design, Anthropic's beta tool for visual work, gives larger teams an admin control over design systems. A design system there is what Claude generates by analyzing a user's brand files and assets, and Claude then builds with its components. Users can keep more than one, but an admin can approve one standard system and lock down edits. Anthropic product designer Nate Parrott noted this option in his July 24, 2026 article on best practices.